After correcting one company's revenue near the top of a spreadsheet, a corporate development manager notices that the valuation ratio further down did not move, because someone had typed the revenue in a second time. The comps-analysis skill, found in the market-researcher plugin of Anthropic's financial-services GitHub repository, has a cross-reference rule for this, and marks it critical. Valuation multiples must reference the operating metrics section of the comparable company analysis, and the same raw data must never be input twice.

The skill's example uses a single cell: if revenue is in C7, the EV/Revenue formula should reference C7. In the formula below, the revenue term would point to C7 instead of holding a retyped number.

```excel
EV/Revenue: =[Enterprise Value]/[LTM Revenue]
```

EV is Enterprise Value and LTM means last twelve months. Built this way, the manager's correction in C7 would carry into the multiple.